**One `thinking:` setting for every Claude model we call?**

*Hoping to define a single constant in our Ruby config and reuse it for old and new models alike. Does that work?*

You need two, because the extended thinking mode in the Claude API depends on the model. Fable / Mythos 5, 5.1 and 5.2, Opus 4.6 and later, and Sonnet 4.6 and later use adaptive thinking. Older models use a token budget.

```ruby
ADAPTIVE = { type: "adaptive" }
BUDGETED = { type: "enabled", budget_tokens: 4000 }
```

Pass the matching hash as `thinking:` on `client.messages.create`. For the older form, `budget_tokens` must be at least 1024 and below the request's `max_tokens`. Don't reuse it on newer models: Fable / Mythos 5/5.1/5.2, Opus 4.7+ and Sonnet 5+ return a 400 if it is sent.